**Q: I'm putting together a cheat sheet for our Python, TypeScript, Ruby, PHP and C# devs. What's the syntax in each Claude SDK for enabling a pair of beta features on the same request?**

All five SDKs take a single list of beta names, and only the punctuation and capitalization differ:

| SDK | Syntax |
| --- | --- |
| Python | `betas=["feature1", "feature2"]` |
| TypeScript | `betas: ["feature1", "feature2"]` |
| Ruby | `betas: ["feature1", "feature2"]` |
| PHP | `betas: ['feature1', 'feature2']` |
| C# | `Betas = ["feature1", "feature2"]` |

Here `feature1` and `feature2` stand for the exact beta names that each feature's documentation gives. Make the call through the SDK's beta namespace (`client.beta`, `$client->beta` in PHP, `client.Beta` in C#), and the SDK sends the `anthropic-beta` header itself.